`zoomCampaignSdk:ready` and `waitForReady()` are the two readiness mechanisms for the Zoom Virtual Agent SDK named in `build-zoom-virtual-agent`, a skill of the partner-built Zoom plugin for Claude (anthropics/knowledge-work-plugins). The first is an event and the second is a call. According to the skill, an integration should use either one to wait until the SDK is ready before it calls any APIs. The skill's lifecycle step reads:

```
3. Wait for readiness (`zoomCampaignSdk:ready` or `waitForReady()`) before calling APIs.
```